Halfway through the general AWS KMS instructions, the developer of a concert-ticket help bot notices a label in the Claude Console sidebar: **Account managed by AWS**. He is trying to have Claude's stored data encrypted with a key from his company's AWS account, and he is no longer sure that he is following the right steps.

That label identifies an organization on Claude Platform on AWS. Customer-managed encryption keys (CMEK), which let Anthropic encrypt certain data at rest with a key the customer holds, use AWS KMS there too, but Claude Platform on AWS has its own setup page. The general AWS KMS page is meant for Claude Platform and Claude Enterprise. He switches to the Claude Platform on AWS setup page and makes sure that whoever carries out the setup holds the Admin role, which that product requires.